Group spend limits are an additional cost control available to organizations on a Claude Enterprise plan. Besides the organization-wide spend limit, which caps spending for the organization as a whole, an Enterprise organization can set spend limits at the level of a group. The Claude Help Center article "Manage groups and group spend limits on Enterprise plans" explains how they are managed.